**Requests one and two of the self-test**

`drop_block_probe.py`, a Python probe for preserved thinking on the Claude API, opens its self-test with a mint: a one-turn conversation that makes the target model produce a `thinking` block. Request two is the honest replay, which returns that block unchanged as turn two of the same conversation. Preserved thinking requires a block to match the history before it, and nothing has been altered, so the expected response reports no transformations:

```text
input_transformations: []
```